**Attempts that fail after about five minutes in Claude Desktop on 3P**

Requests from third-party (3P) Claude Desktop that fail roughly five minutes into each attempt match a known pattern: a proxy between the app and the provider is holding back the SSE `ping` events, so no bytes reach the session. A larger idle timeout only postpones that failure, and the proxy should stream without buffering. A different case is a provider that needs more time before producing its first output on a large request. For that case, increase `inferenceStreamIdleTimeoutSec`.